**Everything in my plugin loads fine in Claude Code. Once it's in Anthropic's directory, it'll all load the same way on claude.ai, won't it?**

Don't assume so from a Claude Code test. Anthropic's directory is the catalog that people browse on claude.ai and in Cowork, so a listed plugin gets added in places other than Claude Code. Whether each of your plugin's components loads there is a separate question.

The component support table on claude.com answers it. Compare your plugin's components against that table to see which ones load on claude.ai and in Cowork. Make this check before you submit, and then open the developer portal at claude.ai/directory/manage to send the plugin in.